**Q: What's the record schema for summary-indexed chunks in the Claude Cookbook RAG notebook? I want to produce compatible JSON from my own pipeline.**

Each chunk becomes a JSON record with four fields: `chunk_link`, `chunk_heading`, `text` and `summary`. In the Claude Cookbook retrieval augmented generation guide (July 2, 2024), the first three are copied from the original chunk, and `summary` holds the 2-3 sentence summary written by Claude (`claude-haiku-5-5` in the code). The Python looks like this:

```python
summarized_doc = {
    "chunk_link": doc["chunk_link"],
    "chunk_heading": doc["chunk_heading"],
    "text": doc["text"],
    "summary": summary,
}
summarized_docs.append(summarized_doc)
```

After the loop finishes, the whole list is written out:

```python
with open(output_file, "w") as f:
    json.dump(summarized_docs, f, indent=2)
```

The file is therefore a single JSON array of records, indented by two spaces.